**Q: I've covered system, assistant, user, stream and result messages in my Claude Agent SDK handler, yet other stuff still shows up, something about rate limits. Do I have to process these for the agent to keep going?**

No. `SystemMessage`, `AssistantMessage`, `UserMessage`, `StreamEvent` and `ResultMessage` are the five core types, and together they cover the full agent loop lifecycle. On top of those, both the Python and TypeScript Claude Agent SDKs yield observability events, for example rate-limit status and task notifications. None of these are required to drive the loop.

Handle them if your application wants that information, and skip them otherwise. Just don't write your handler as though only five types can ever appear. The Python and TypeScript message types references give the complete lists.